An IT technician who handles his family's gadgets likes to know what an add-on contains, and which address it talks to, before installing it. For the Tinyphone plugin in the Claude marketplace, which keeps only chosen apps on a kid's or a parent's iPhone, the listing spells this out. It includes a connector named Tinyphone that connects to `mcp.tinyphone.app`. It also includes skills, each covering one topic:

- `tinyphone-cannot-do`: what Tinyphone cannot do
- `tinyphone-compare`: Tinyphone compared with alternatives
- `tinyphone-family-members`: the people who manage a family's phones
- `tinyphone-focus-phone`: your own or an old iPhone with fewer apps
- `tinyphone-guided-access`: Guided Access on iPhone and iPad when it fails
- `tinyphone-lost-phone`: a lost or stolen iPhone that Tinyphone manages

He will also need Tinyphone for Mac on macOS 27.